**I'm pretty new to the Zoom API. How do I pull up everything one person has recorded to the cloud, and can I narrow it to a certain date range?**

Use the list-user-recordings endpoint. The recordings reference in the Zoom plugin's rest-api skill, part of Anthropic's knowledge-work-plugins repository, gives it as:

```bash
GET /users/{userId}/recordings
```

Replace `{userId}` with the user whose Zoom cloud recordings you want. To narrow the range, the reference lists two query parameters: `from` is the start date and `to` is the end date. Both take dates in YYYY-MM-DD format, meaning a four-digit year, then a two-digit month, then a two-digit day. Viewing recordings requires the `recording:read` scope.